The monitoring for a sports scouting service raises an alert whenever a live Claude call returns an HTTP error. It caught a club-paid request that tried to run statistics code, yet it stayed silent about club-paid reports that failed in a bulk job.

The two failures surface in different places. The service uses Linked billing, the beta Claude Platform OAuth feature that charges Claude API usage to a customer's Claude organization.

| Customer-billed request | How it's refused |
| --- | --- |
| Uses billable code execution features | The API returns a 400 |
| Sits inside a message batch | That request's result is `errored` with an `invalid_request_error` |

The monitoring must therefore read each batch result, since the batch's other requests run as usual. Both cases have the same remedy: the service pays for the request itself, unless Anthropic has limited its organization to billing customers.